After the HIPAA configuration is applied on a Claude Enterprise plan, Cowork (local mode) shell commands may be unable to reach hosts listed under **Additional allowed domains**, with only `anthropic.com` hosts, `claude.com` hosts and any Cowork monitoring OpenTelemetry collector still reachable. One cause is that **Domain allowlist** was left on **All domains** when the configuration took effect, which makes those added entries do nothing. Having an Owner pick another preset in **Organization settings > Capabilities** fixes it, and doing so beforehand prevents it.